Including a credential's secret in a request always counts as a write in the Claude Tag API (beta, for Claude Enterprise organizations only). Other requests that would leave a resource exactly as it is write nothing at all. The visible effect of sending the secret is a moved timestamp on the credential, named `updated_at` (Java, PHP: `updatedAt`; C#, Go: `UpdatedAt`).